# Code Review: Summarizing Connector Usage per RBAC Group

This plain Python function processes a parsed JSON response from Get Connector Usage, the beta Claude API endpoint `GET /v1/organizations/analytics/connectors` (Claude Enterprise plan, API key with `read:analytics`). The request used `group_by[]=rbac_group_id`.

```python
def summarize(body):
    out = {}
    for row in body["data"]:
        key = (row["rbac_group_name"], row["connector_name"])
        out[key] = {
            "chat": row["chat_metrics"]["distinct_session_connector_used_count"],
            "office": row["office_metrics"]["distinct_session_connector_used_count"],
        }
    return out
```

**Key on the id.** `rbac_group_name` is a display name that arrives when name resolution is available. It is null for a deleted group or an unresolvable name, so several groups could collapse into one key. The stable key is `rbac_group_id`, the tagged `rbac_group_...` identifier spelled as in the spend-limits API. It exists here only because the request grouped by it.

**Chat counts conversations.** `chat_metrics` reports `distinct_conversation_connector_used_count`, as does `chat_cowork_unified_metrics.chat`. The session field belongs to `claude_code_metrics`, `cowork_metrics`, `chat_cowork_unified_metrics.sessions` and the Office products.

**Office metrics are nested.** The count sits under `excel`, `outlook`, `powerpoint` and `word` inside `office_metrics`.

**Pagination is ignored.** Besides `data`, the body has `next_page`, an opaque cursor that is null only when results are exhausted. The caller needs it.

```python
def summarize(body):
    out = {}
    for row in body["data"]:
        key = (row["rbac_group_id"], row["connector_name"])
        out[key] = {
            "label": row.get("rbac_group_name") or row["rbac_group_id"],
            "chat": row["chat_metrics"]["distinct_conversation_connector_used_count"],
            "office": {
                app: row["office_metrics"][app]["distinct_session_connector_used_count"]
                for app in ("excel", "outlook", "powerpoint", "word")
            },
        }
    return out, body["next_page"]
```